Jason Clinton's article "Zero risk isn't the job: a CISO's guide to agentic AI" names a leading internal threat from AI agents. For many organizations, the Anthropic Deputy CISO writes, the most likely threat vector for agentic systems is a data leak enabled by connecting disparate systems through personal agents with insufficient oversight. He qualifies the claim as applying to many organizations, and lists prompt injection as another concern.